**Anonymous visitors can chat with my Claude Managed Agents bot, and its tools use `auto`. Which tools should I lock down?**

Lock down every tool that you would not let those visitors run without review, by setting its permission policy to `always_ask`. Under `auto`, the server evaluates each tool call itself, and it counts text in `user.message` events and in the description of a `user.define_outcome` event as your intent as the developer. A visitor's untrusted words relayed through either one get that same weight, so they can get a call allowed. With `always_ask`, the call waits until your application sends a `user.tool_confirmation` event.

```json
{
  "type": "agent_toolset_20260401",
  "default_config": { "permission_policy": { "type": "auto" } },
  "configs": [
    { "name": "bash", "permission_policy": { "type": "always_ask" } },
    { "name": "web_fetch", "enabled": false },
    { "name": "web_search", "enabled": false }
  ]
}
```